**Q: Has anyone outside Anthropic actually tried to break Claude Duet? I think I read that an outside firm tested it.**

You read correctly. Anthropic says an external firm penetration tested Claude Duet, the app in which Claude works as a proactive agent, which means the firm probed it for security weaknesses the way an attacker would. Red teams, groups that play the adversary, penetration tested it as well. This work is part of the adversarial tests that Anthropic says it runs on Claude Duet's security infrastructure. Claude Duet is also covered by Anthropic's public bug bounty program.